The diagnostics reference of the ad-manager skill, in Anthropic's Small Business plugin, sets its campaign status cutoffs relative to the account's own trailing 90-day average and not to an industry benchmark. Its reason is that "Benchmarks from the internet do not know this owner's market." In the worked example for Okonkwo Mechanical, the account pays USD 76 per lead against its own trailing average of USD 58, which is 31% worse and earns the status Watch.